# Using Claude's style variables in an MCP App's CSS

An MCP App is a widget that Claude renders inside a sandboxed iframe in the conversation. When the widget connects, Claude hands it a `hostContext` object whose `styles.variables` field holds CSS custom properties for colors, fonts, border radii and border widths. The helper `applyHostStyleVariables(variables)` from `@modelcontextprotocol/ext-apps` writes each of them onto `:root`. From that point the stylesheet reads them like any other custom property, with `var(--name)`.

The second argument of `var()` is a fallback, used when the variable isn't defined. A widget rendered outside a host receives no variables, so fallbacks are what keep it readable there. Body text shows the pattern:

```css
body {
  font-family: var(--font-sans, system-ui, sans-serif);
  color: var(--color-text-primary, light-dark(#141413, #faf9f5));
}
```

Inside Claude, the text takes `--font-sans` and `--color-text-primary` from the host. Without a host, the font becomes `system-ui, sans-serif`, and the color becomes `#141413` in a light color scheme or `#faf9f5` in a dark one.

Dark mode needs no second set of rules. Claude writes its token values with the CSS `light-dark()` function, which chooses between two values according to the color scheme in effect. After `applyDocumentTheme(theme)` has set the root `color-scheme`, each `--color-*` variable resolves to the matching variant, and the app doesn't have to write `[data-theme]` selectors for them. The document head should still carry `<meta name="color-scheme" content="light dark" />`, because that tag covers the first paint before the script runs.